**Working out when an expiring Claude conversation is removed**

Suppose the final message in a chat arrives on March 1 at 3PM UTC and the organization keeps chats for 30 days. The chat is deleted on March 31 at midnight UTC, not at 3PM. Scheduled deletions happen at midnight UTC under the custom data retention controls of the Claude Enterprise plan. Changing the retention settings works differently: data outside the new period is deleted immediately upon saving.